**Typing the loop variable for a beta Claude response in C#**

Seeing that several types in the beta messages namespace lack a prefix, a developer might declare the loop over a beta reply with an unprefixed block type. In Anthropic 13.1.0, `Speed`, `Display` and `Effort` do go without `Beta`, and so do helper unions such as `Tool` and `ContentBlock`. Response blocks do not follow them. The element type to write when iterating the content of a `BetaMessage` is `BetaContentBlock`.

```csharp
BetaMessage resp = await client.Beta.Messages.Create(betaParams);
BetaContentBlock first = resp.Content[0];
```